A developer writing MCP tunnel management code from scratch should skip the deprecated Claude Admin API endpoints, including `/v1/organizations/tunnels/{tunnel_id}/archive`, since that endpoint is due for removal after a migration window. The recommended setup has three parts. The credential is a WIF token with the `workspace:manage_tunnels` scope, the `anthropic-beta` header is set to `mcp-tunnels-2026-06-22`, and the requests go to the Claude API. The path there that replaces the Admin API endpoint is `/v1/tunnels`.